While benchmarking a bicycle-parts compatibility agent on Claude Sonnet 5, an engineer finds one run that is oddly cheap and is tempted to call it a win. A low bill can also mean the agent did less work.

Anthropic's August 24, 2026 triage-agent test on Claude Sonnet 5 had such a run. In the arm that switched effort and added a tool mid-session, one of five sessions cost only $0.82 USD. Claude Sonnet 5 had mis-called the search tool after compaction, the step that summarizes earlier history, and received empty results. Anthropic kept that session in, so the arm's reported average is $0.95 USD; without it the average is $0.98 USD. The engineer can do likewise: compute cost from the `usage` fields, read the tool calls that follow compaction in any outlier, and report the average with and without it.